A build engineer at a hotel-booking company runs every assistant test on each pull request. Developers wait too long and the bill keeps climbing, so he must decide what to cut.

Anthropic's guide to the anatomy of effective commerce agents (September 2026) says a full suite on every pull request is too slow and too expensive to survive, and advises building a CI set from it. The core set holds the highest-traffic requests and every safety case. Cases for whatever the change touched are added on top:

- For a skill, its own cases and its neighbors' boundary cases.
- For a tool, every case that calls it.
- For the shared prompt, the full eval suite, since everything reads the system prompt.

The cases come with the change. A team contributing a skill also contributes its cases, including negative cases and boundary cases against neighboring skills.